Outside developers who want to file an issue or open a pull request against Anthropic's Claude Code skill for building on Claude Managed Agents will find that neither is accepted. The project is also not maintained. Both conditions appear in the CONTRIBUTING.md file of the GitHub repository anthropics/launch-your-agent, which gives the repository's status as a lightweight-track reference release.